**Is the `reason` on a `not_applied` fallback credit free text, or can I safely match on it? This is the beta Claude Messages API.**

You can match on it. When `usage.fallback_credit.status` has `type: "not_applied"`, meaning that the `fallback_credit_token` on your retry produced no billing reprice, `reason` comes from a closed enum of twelve values:

- `body_mismatch`
- `continuation_excluded`
- `continuation_only`
- `expired`
- `invalid_target_model`
- `not_enabled`
- `reprice_unavailable`
- `temporarily_unavailable`
- `variant_fields_present`
- `wrong_organization`
- `wrong_platform`
- `wrong_workspace`

Additions to this vocabulary arrive as deliberate schema updates. One value brings an extra field: with `variant_fields_present`, the status object also has `remove_to_redeem`, which lists the request fields to remove so that a retry can redeem the token.